A 3D-printing shop runs its quoting agent's scripts on a machine in the workshop, behind a tight firewall. The job is only to measure uploaded models and estimate material. The owner is surprised to see the agent searching the internet anyway.

The firewall does not govern those calls. In Claude Managed Agents, `web_search` and `web_fetch` run on Anthropic's servers. A self-hosted environment (`config: {type: "self_hosted"}`, where tool execution happens in a container the developer controls) does not limit them, and neither does `unrestricted` networking. The restriction through `allowed_hosts` belongs to `limited` networking, and the `networking` block does not apply to self-hosted environments.

The control that works here is on the agent. Setting `enabled: false` on each tool's `configs` entry in the agent toolset turns it off, which is the recommended state unless the job needs the web. A quoting task on uploaded files does not.